**I'd rather skip OIDC discovery when registering a federation issuer with the Claude API. What fields do the other two key modes need?**

Both are set in the `jwks` object of `POST /v1/organizations/federation_issuers`. Type `explicit_url` requires `url`, the fixed JWKS endpoint that keys are fetched from, and accepts an optional `ca_cert_pem`:

```json
"jwks": {
  "type": "explicit_url",
  "url": "https://idp.example.com/jwks"
}
```

Type `inline` requires `keys`, an array holding at least one JWK object. The keys are supplied directly, so no network fetch takes place. An empty array doesn't meet the one-item minimum. In either mode the `issuer_url` is not fetched and serves only as the value matched against the JWT's `iss` claim.